A logistics planner has one Claude model build delivery schedules while a second model gives it guidance. The developer upgrades the working model to Claude Fable 5.2, leaves the guiding model on Claude Fable 5.1, and gets a 400 error.

This arrangement is the advisor tool, which is in beta. The working model is the executor, and the advisor must be at least as capable as it. A Claude Fable 5.2 or Claude Mythos 5.2 executor accepts only Claude Fable 5.2 or Claude Mythos 5.2 as its advisor. A Claude Fable 5.1 or Claude Mythos 5.1 advisor returns a 400 `invalid_request_error`.

Set `model` in the advisor tool definition to `claude-fable-5-2` or `claude-mythos-5-2`. Make the change in new conversations: it edits `tools`, so by default a request that sends earlier thinking blocks back afterward returns a 400 error.